**Q: We're thinking about auditing our own AI efforts, so I'm curious: how did Advantage Solutions take stock of what it had, and what did it learn?**

In early 2026, Advantage Solutions, a North American retail services company, commissioned an enterprise AI diagnostic with Tenex, an AI transformation firm. The diagnostic surfaced more than 50 active AI use cases at varying levels of maturity. It also made clear that the company needed three things: governance, fluency and a clearer set of priorities. Advantage Solutions began deploying Claude Enterprise after the diagnostic. Anthropic's case study reports that the count of AI use cases surfaced organically across the business later grew to more than 100, up from 50 at the time of the diagnostic.